**`status: "running"` tool results on a message thread**

`status: "running"` on a `tool_result` block is used with async tools. In a continue request of a Claude API message thread (beta), such a block, or a later `tool_result` for the same call, can return a 404 `thread_not_found`. Put these blocks, along with the full conversation, in a new create request, which accepts every result that a request without `thread` accepts. A later request with such a block can hit the error again right after that replay. This doesn't always mean that the API couldn't store the conversation.